Hana administers her design agency's Claude API organization. The owner has asked for two things: spending hour by hour on a launch day, and a single pull covering the last quarter.

Dollar figures come from the Cost API (`cost_report`) in Anthropic's Admin API, which she calls with an Admin API key (`sk-ant-admin...`). It groups data into time buckets, which are fixed intervals of aggregated data, and it offers only one size: `bucket_width` set to `1d`, one day. An hourly dollar breakdown is therefore not available from this endpoint. For activity within the launch day, the Messages Usage API (`usage_report/messages`) reports tokens at `1h` or `1m`.

A single Cost API request also returns at most 31 buckets, which is 31 days, so the quarter takes more than one request. The Claude Cookbook's Python example respects the cap like this:

```python
"bucket_width": "1d",
"limit": min(days_back, 31),
```